What happens with spam transactions and anything that has no account yet? I'm new to this and I don't want a half-finished mapping.

The tres-erp-rule-suggestions skill in the TRES Finance plugin for Claude Code handles both before any ERP rules are proposed. Claude shows you noise candidates, such as SPAM and IGNORED, along with their transaction counts, and asks which ones to ignore. It then flags missing coverage: assets that have no inventory account, and tags that have no matching account in the chart of accounts. The skill's stated principle is "Align on each layer before proposing rules. Don't present rules with `?` placeholders — resolve unknowns first." So open questions get answered before the rule table appears.